One brewery cancels its subscription to a recipe-scaling assistant just as another joins, and the developer considers renaming the old AWS setup for the newcomer. The assistant runs Claude on Amazon Bedrock and keeps each client's retained conversations in customer-controlled storage.

Under Enterprise Frontier Safeguards (EFS), that shortcut is ruled out. A Bedrock project serves one end customer alone, and neither a project nor a user profile may ever be reused for another. The separation lets Anthropic isolate an issue with one end customer from the others. The new brewery gets its own profile and a new project, created with the `aws_review` data retention mode:

```bash
aws bedrock create-project \
  --name example-co \
  --data-retention mode=aws_review \
  --region us-east-1
```

She keeps both the project's ID and its ARN from the response, because later steps, including linking the project to the profile, use them.